Strib Walker, Head of Product at the finance AI company Rogo, told Anthropic that a big part of getting started with AI at a financial institution is operationalizing it effectively. Strong underlying intelligence is important, he said, but making it usable in real workflows takes time and effort. By his account, that means building processes, integrations, and validation layers around it.